**I remember the Claude Cookbooks presenting `voyage-law-2` and `voyage-finance-2` as models you could already call. Did it?**

It did not. The Claude Cookbooks embeddings guide listed those two among four specialized Voyage AI models marked "coming soon": `voyage-finance-2`, `voyage-law-2`, `voyage-multilingual-2` and `voyage-healthcare-2`. The guide introduced that list by saying Voyage was actively developing more advanced and specialized models. The "coming soon" label describes their status when the guide was written. The models that the guide showed in its table of recommended embedding models, with context lengths and embedding dimensions, were the generalist `voyage-2` and the code-optimized `voyage-code-2`.